A developer at a driving school feeds dashboard photos to Claude and fears a subtle error: the right number with the wrong unit. The Claude Cookbook vision best-practices notebook (May 8, 2024, Anthropic Python SDK, model set to `claude-opus-5-5`) recorded exactly that. Shown a speedometer with only the question "What speed am I going?", Claude answered 140 kilometers/hour when the correct reading was 140 miles/hour.

The notebook's remedy was few-shot prompting, which means adding solved examples to the prompt. Two earlier user turns carried other speedometer images with the same question, each followed by an assistant turn: "You are going 70 miles per hour." and "You are going 100 miles per hour." When the original image came third, Claude answered 140 miles per hour.

Few-shot prompting with images doesn't always work, so the developer should try it on the school's own photos.